**Do we have to finish setting up Enterprise Frontier Safeguards before Claude Opus 5.6 works for us in GovCloud?**

Setup isn't part of it. In AWS GovCloud (US), Amazon Bedrock offers Claude Opus 5.6 to customers who are eligible for Enterprise Frontier Safeguards, and those customers don't set up Enterprise Frontier Safeguards to get this access. Eligibility is the condition.

The model is available there solely with zero data retention, so the route of turning on 30-day retention for Claude Opus 5.6 isn't how access works in GovCloud. To learn whether your particular account can use the model in AWS GovCloud (US), ask your AWS account team.